Delivery and bid warnings on a ChatGPT Ads campaign can be assessed from campaign settings that have been confirmed, instead of from guesses about algorithm behavior. That is the approach taken by a skill in the independent Claude plugin OpenAI Ads Optimizer by Automations.app, and the skill is named bid-strategy-diagnostics.